A file saved by one agent is visible to the rest, while a remark made in one agent's conversation is not. Take a Claude Managed Agents (beta) multiagent session in which the delegating agent, the coordinator, has worked out which twelve test files are failing. A subagent asked only to "fix the failures" has not seen that analysis, and it does not get the coordinator's tools either. The twelve names must be spelled out in the hand-off message or written to a file. The reason is that each agent runs in a separate thread, and threads have the filesystem in common but not history or tools.